A blog post from another company convinced a subtitle-translation startup to copy its setup for handling edited chat history with Claude Fable 5.1. The post never said which platform it ran on, and the startup may reach Claude through a different one.

That gap matters for preserved thinking, the check that ties each thinking block to the conversation and model that produced it. Its opt-in controls have per-platform availability, so an integration confirms them for the platform it actually uses before relying on them. The startup's developer checks current availability first, then writes the platform, model and enforcement status into the opening section of the migration report. Where the production setting is offered, she chooses `"error"` or `"drop_block"` explicitly, since defaults differ by model and by surface.